How to Set Up, Watch and Recover a Vouch Pipeline

These steps use Vouch, a plugin in the Claude plugin marketplace whose projects are pipelines made of stages.

1. Scaffold the project with vouch-init. It works interview-style and leaves you with pipeline.md, the description of your stages, along with an initial state file. A budget.json wallet and a checklist.md witness template are both optional outputs.

2. Know what happens inside a stage when the pipeline executes. Each one is handled by the vouch-stage subagent, which looks up the stage's description in pipeline.md and carries out what it calls for, whether that is an LLM call, a tool invocation or a computation. The result is written as JSON.

3. Check on the project with vouch-status, which is useful at any point during a run or after it. It prints a compact dashboard covering the progress of the current run, a breakdown by phase, the last N runs, the budget balance and the latest adversary survival rate. The adversary here is vouch-adversary, the plugin's component for verifying claims.

4. If the run fails or is interrupted, continue it with vouch-resume. Phases in the failed or skipped state are run again, and phases that already completed are left undisturbed. Typical moments for this step are after a crash or after you have topped up the budget.